The operations manager at a packaging plant opens the morning numbers, sees an OEE figure that doesn't match what she knows of yesterday, and stops believing the rest of the page. The Claude for Manufacturing plugin anticipates that reaction. Its `daily-production-report` skill computes availability against planned production time, so a wrong shift boundary makes every OEE figure wrong. The plugin's `time-config.md` file points out that OEE is the number everyone in operations knows by heart, and that a wrong one therefore destroys trust in the whole report. The place to fix it is the `onboarding` skill's time interview, which establishes the shift pattern, the start of the production day, the handling of shifts that cross midnight, and the definition of planned production time.